**Q: For a Claude Tag dashboard, can I label a channel "Respond automatically" whenever the reply mode's source is `default`?**

Not reliably. In the Claude Tag API (beta, Claude Enterprise organizations only), a channel that stores no reply mode shows `null` for `reply_mode`. A read of the values that apply, made with `include_inherited` set to `true`, gives its source as `{"type": "default"}`. That tells you nothing is stored, which isn't the same as Claude running in `automatic`.

Claude uses `automatic` there only when two things are both true: no person chose an unstored mode in Slack, and no person attached the channel to an on-call setup before Claude's first use. A label such as "no mode stored" is the accurate one.